An effort switch paired with an added tool lowered the cache hit rate by an amount that depended on when the two changes arrived. Anthropic's August 2026 triage-agent test on Claude Sonnet 5, with the 5-minute cache, measured cache reads as a share of prompt tokens. Made on the first request after compaction (the step that summarizes a long conversation), the changes left the share at 91%, equal to sessions with no changes. On the request that triggered compaction the share was 86%, and mid-session it was 85%.